`TERMINAL` is the set that the Claude Cookbook's Python code defines to decide when to stop reading an Outcomes event stream in Claude Managed Agents (beta). Outcomes has a grader agent check the work against a rubric, and each pass ends with a `span.outcome_evaluation_end` event. The handler stores that event's `result` in `res` and breaks out of the loop when the value is in the set.

```python
TERMINAL = {"satisfied", "max_iterations_reached", "failed", "interrupted"}
res = None

with client.beta.sessions.events.stream(session.id, betas=["managed-agents-2026-04-01"]) as stream:
    for ev in stream:
        if ev.type == "span.outcome_evaluation_end":
            res = ev.result
            if res in TERMINAL:
                break
```